Continuing a Claude API conversation from a summary means rebuilding `messages`: the summarized turns come out, and the new turn goes after their replacement. Claude then sees the summary in the spot where the earlier messages were. The replacement, which must be the first item in `messages`, is the signed `compaction` block that the beta on-demand compaction feature returned when the application asked for a summary.